Interview group 9, "Templates", in the Claude for Manufacturing plugin's `onboarding` skill collects five documents. Each is specific to the plant and often to a customer program, and each is consumed by one other skill in the plugin. The NCR (nonconformance report) form goes to `ncr-writeup`, the 8D format to `root-cause-capa`, the quote layout to `quote-build`, the supplier RFQ package to `supplier-quote-request`, and the trade study memo to `trade-study-report`.